No request to Claude Sonnet 5.6 runs without thinking, because the model has no off switch for it. Leaving the thinking setting out of a Claude API call doesn't turn it off either: a call with no `thinking` field (spelled `Thinking` for C# and Go SDK users) still runs in the model's one mode. That mode is called adaptive thinking, and a developer who prefers to state it outright can send:

```text
thinking: {"type": "adaptive"}
```